**I'm building a lookup table for logs from our Windows app, which uses the Zoom Video SDK. What are the session-related error numbers, including the password ones?**

Session errors in the `ZoomVideoSDKErrors` enum sit in the 3000+ range. The Windows API reference in the partner-built Zoom plugin (anthropics/knowledge-work-plugins) lists eleven, from 3001 to 3011. The two password codes are 3008, `ZoomVideoSDKErrors_Session_Need_Password`, and 3009, `ZoomVideoSDKErrors_Session_Password_Wrong`. A failed join is 3001.

```cpp
// Session errors (3000+)
ZoomVideoSDKErrors_Session_Join_Failed = 3001,
ZoomVideoSDKErrors_Session_No_Rights = 3002,
ZoomVideoSDKErrors_Session_Already_In_Progress = 3003,
ZoomVideoSDKErrors_Session_Dont_Support_SessionType = 3004,
ZoomVideoSDKErrors_Session_Reconnecting = 3005,
ZoomVideoSDKErrors_Session_Disconnecting = 3006,
ZoomVideoSDKErrors_Session_Not_Started = 3007,
ZoomVideoSDKErrors_Session_Need_Password = 3008,
ZoomVideoSDKErrors_Session_Password_Wrong = 3009,
ZoomVideoSDKErrors_Session_Remote_DB_Error = 3010,
ZoomVideoSDKErrors_Session_Invalid_Param = 3011,
```